A publishing house recently moved to Claude Enterprise, and its IT manager, Gareth, has been circulating a spreadsheet asking staff whether they have their own Claude account under a work address. Half the company hasn't replied.

Domain claiming, available on Enterprise plans only, gives him the list directly. After verifying the company's domain, an Enterprise admin can view all existing personal accounts (Free, Pro and Max) on that domain that aren't already in the organization. Each entry shows the email address, plan type, account creation date and last active date, and the list can be exported as a CSV.

Gareth can use this view to understand the scope of the migration before initiating a claim. He should also check which accounts are in the company's identity provider (IdP), because people who aren't in it won't be able to sign in after migration unless they are added.